**Q: Curious how srt-proxy copes when one side is much slower than the other, say a fast uploader and a sluggish server. Where does the data pile up?**

`srt-proxy`, the standalone HTTP proxy of Anthropic's Sandbox Runtime, applies backpressure rather than buffering the difference. A slow upstream server holds back the client's upload, and a slow client holds back the upstream's response.

Bun needs extra handling. For a handed-in connection, Bun's HTTP server keeps reading a request that has been paused, and it reports room to write while its socket's queue grows. Under Bun, the proxy therefore pauses the socket and watches the queue itself.